No API key has to be copied or pasted in order to give Claude access to short links and click analytics on Linkly. Access comes from an OAuth sign-in with a Linkly login instead. This is the authentication method of the Linkly connector listed in the Claude marketplace, whose listing states: "Sign in with Linkly via OAuth; there are no API keys to copy or paste."